To find out how many input, output, cache read and cache write tokens each model has used in the current Claude Code session, along with a dollar figure per model, type this at the prompt:

```text
/usage
```

The numbers appear beneath the **Session** heading. That block also gives the `Estimated cost`, the total duration for the API, the total wall duration, and the total code changes as lines added and lines removed. Its dollar amounts are estimates intended for API users, and on Pro, Max and Ultra plans they are not the bill.